A bike-share company trains new engineers with flashcards about the tools in its stack. One draft card reads, "The agent service is not HIPAA-eligible, but the part that only stores logins may be rated separately." The engineer editing the deck is unsure about the second half.

The card describes Claude Managed Agents and its vaults feature, both in beta under the header `managed-agents-2026-04-01`. A vault is a collection of one end user's credentials for third-party services. The second half of the card is wrong: Managed Agents is not eligible for HIPAA, the US health-information law, and that status applies to all Managed Agents sub-features, vaults included.

The rule should not be confused with zero data retention (ZDR), which has an exception for self-hosted Managed Agents under Legacy ZDR. That exception concerns ZDR only.